Managing a live stream event from Claude calls for ways to set it up, change it and control where it goes. Tools named `create_event`, `edit_event`, `get_event` and `list_user_events` cover the event itself, while `edit_event_destination` and `list_event_destinations` cover its destinations. A further tool, `enable_event_external_scheduled_broadcasts`, concerns external scheduled broadcasts. All seven appear in the tool list of Restream, a plugin in the Claude marketplace.